Claude Opus 5.6 is available with Zero Data Retention, abbreviated ZDR, for eligible enterprise customers. Anthropic's changelog gives two routes to it: the Claude Platform, or cloud platforms that have a relationship with Anthropic or its partners. The statement is limited to enterprise customers who are eligible, and it names Opus 5.6 specifically.